# Self-test: thinking parameters on Claude Opus and Sonnet models

Predict the Claude API's behavior for each request, then check the answer.

**1. A request to Claude Opus 5 has no `thinking` field. Does the model think?**
Yes. Leaving the field out runs adaptive thinking, exactly as `{type: "adaptive"}` does. Claude Sonnet 5 also runs adaptive thinking when the field is omitted, and it is on by default on Claude Sonnet 5.5. Opus 5 never returns the raw thinking tokens.

**2. Claude Opus 5 receives `thinking: {type: "disabled"}` at effort `max`.**
The result is a 400. Opus 5 supports effort up through `max`, but `disabled` is accepted only at `high` or lower. Effort `xhigh` fails the same way.

**3. Claude Sonnet 5.5 receives `thinking: {type: "disabled"}` at effort `low`.**
This is also a 400. Sonnet 5.5 turns thinking off through `{type: "between_tools"}`, at effort `high` or below.

**4. That `between_tools` request is sent to Claude Sonnet 5.6.**
It returns a 400. Sonnet 5.6 cannot turn thinking off, and neither can Claude Opus 5.5 or Claude Opus 5.6. On Opus 5.5, effort is the only control.

**5. Can a request set a manual thinking budget with `budget_tokens` on Claude Opus 4.8?**
No. That parameter is removed on Opus 4.8, Claude Opus 4.7 and Sonnet 5. The two Opus models support only adaptive thinking.

**6. Can a request tune sampling parameters on those three models?**
No. Opus 4.7 and Opus 4.8 removed them. Sonnet 5 rejects non-default values, and on API version `2026-10-21` it rejects any value.